**Validating an MCP OAuth credential on Claude Platform on AWS**

*We use Claude Platform on AWS. Can I send the vault credential check to `api.anthropic.com` with a bearer key like everyone else?*

On Claude Platform on AWS, the beta validation call uses a regional AWS host and is signed with SigV4 using your AWS credentials:

```bash
curl https://aws-external-anthropic.$AWS_REGION.api.aws/v1/vaults/$VAULT_ID/credentials/$CREDENTIAL_ID/mcp_oauth_validate \
    -X POST \
    -H 'anthropic-version: 2026-10-21' \
    -H 'anthropic-beta: managed-agents-2026-04-01' \
    --aws-sigv4 "aws:amz:$AWS_REGION:aws-external-anthropic" \
    --user "$AWS_ACCESS_KEY_ID:$AWS_SECRET_ACCESS_KEY" \
    -H "x-amz-security-token: $AWS_SESSION_TOKEN" \
    -H "anthropic-workspace-id: $ANTHROPIC_AWS_WORKSPACE_ID"
```

`--aws-sigv4` and `--user` handle the signing, `x-amz-security-token` carries the session token, and `anthropic-workspace-id` names the workspace. The version header and the Managed Agents beta header match those of the direct Claude API call.